**The global `SDKERR_*` codes of the Zoom Windows Meeting SDK**

Apart from its authentication codes, the Zoom Windows Meeting SDK has a global family of result codes prefixed `SDKERR_`. The troubleshooting checklist in the partner-built Zoom plugin (`anthropics/knowledge-work-plugins`) lists them from 0, `SDKERR_SUCCESS`, to 31, `SDKERR_NOT_IN_MEETING`. That checklist is written for SDK v6.7.2.26830 and warns that error codes, like required callback methods and API behavior, vary by version. The installed version is shown in `SDK/x64/version.txt` and on the Details tab of the `sdk.dll` properties.

The first six errors are general. `SDKERR_NO_IMPL` (1) marks a feature that is currently not available, `SDKERR_WRONG_USEAGE` (2, spelled that way) incorrect usage, and `SDKERR_INVALID_PARAMETER` (3) a wrong parameter. Code 4, `SDKERR_MODULE_LOAD_FAILED`, reports a failed module load; 5, `SDKERR_MEMORY_FAILED`, that no memory was allocated; and 6, `SDKERR_SERVICE_FAILED`, an internal service error.

Several codes describe the SDK's state or how it is called. Using it before initialization yields `SDKERR_UNINITIALIZE` (7), and using it before authorization yields `SDKERR_UNAUTHENTICATION` (8). `SDKERR_OTHER_SDK_INSTANCE_RUNNING` (14) means another instance is in progress, and `SDKERR_TOO_FREQUENT_CALL` (18) that API calls come too often. Less specific are `SDKERR_UNKNOWN` (13) and `SDKERR_INTERNAL_ERROR` (15).

A last group covers refusals. `SDKERR_NO_PERMISSION` (12) means no permission, while `SDKERR_FAIL_ASSIGN_USER_PRIVILEGE` (19) means a user cannot be given the new privilege. The meeting lacks support for the requested feature under `SDKERR_MEETING_DONT_SUPPORT_FEATURE` (20), the operating system lacks support for a setting under `SDKERR_SETTING_OS_DONT_SUPPORT` (25), and email login is turned off under `SDKERR_EMAIL_LOGIN_IS_DISABLED` (26).